**Sending an event creates something new, so that's `sessions.create`, right? I'm writing up permissions for Claude Models on Google Cloud (Anthropic managed).**

Not quite. `sessions.create` authorizes only `POST /v1/sessions`. Sending an event to an existing session needs `sessions.update`, a Google Cloud IAM permission found in `roles/claude.user` and `roles/claude.admin` but not in `roles/claude.viewer`. Your write-up should list these five routes under it:

```
POST   /v1/sessions/{session_id}
POST   /v1/sessions/{session_id}/events
POST   /v1/sessions/{session_id}/resources
POST   /v1/sessions/{session_id}/resources/{resource_id}
DELETE /v1/sessions/{session_id}/resources/{resource_id}
```

In order, they update the session, send events, add a resource, change a resource and remove a resource. The last route is the other easy one to misfile: despite the DELETE method, it is checked against `sessions.update`, not `sessions.delete`.